Working at the same company as an app's creator gives a colleague no access to a brand-new OAuth app for Sign in with Claude (beta). New apps begin in testing, which admits test users only, and the creator is the one person already counted as such. To let a QA engineer or designer in, open the **Settings** tab in the Claude Console, type their Claude account email address, click **Add**, and then click **Save changes**. The list that you're editing is called **Test users**.